On the scope of an article, the /kb-article skill in Anthropic's customer-support plugin says to keep each knowledge base article focused: one problem, one solution. It adds what to do when an article is growing too long, which is to split it. This is one of the writing best practices the skill gives Claude for drafting knowledge base content.